**I heard CMEK only rules out JSON outputs on Claude Fable 5.2, and strict tools are fine. True?**

No, both are ruled out. Structured outputs is the umbrella term for strict tool use (`strict: true` on a tool) and JSON outputs. In an organization with customer-managed encryption keys (CMEK), structured outputs aren't available for Claude Fable 5.2 or Claude Mythos 5.2.

For requests you move to either model in such an organization:

- Remove `strict: true` and `output_config.format`.
- Keep `tool_choice` at `auto`, and name the tool you want in the instruction.
- Validate the output or the tool input in your own code.

Forcing the tool isn't a workaround, because Claude Fable 5.2 returns a 400 error for forced tool choice.